**I removed a gateway in Claude Tag and now want it back. I assume I have to rebuild the connection in the bundle from scratch?**

You don't. On the **Federated agent access** page, click **Connect a gateway** in the **Gateways** section and enter the same address as before, for example `https://gateway.example.com`. Removing a gateway leaves its connection in the bundle in a non-working state, and registering the address again restores that existing connection.

The bundle step of the dialog then offers only bundles the gateway isn't in, so the original bundle won't be listed. That is expected, since the connection is still there. Removing and reconnecting is also the way to run the connection check later if you skipped it the first time.